**Remote MCP servers in Claude Code**

An MCP server exposes tools and resources that Claude Code can use. Claude Code can access both, and this gives it two abilities. It can pull context from third-party services, and it can take actions within those services. Anthropic names dev tools, project management systems and knowledge bases as examples of such services.

These servers can be local or remote. On June 18, 2025, Anthropic announced that Claude Code supports remote MCP servers, and the support was available on the day of the announcement. The stated purpose was to let developers connect their favorite tools and data sources, and so personalize their coding experience, without needing to manage local servers.

Anthropic presents the remote kind as a lower-maintenance alternative to the local kind. A developer adds the vendor's URL to Claude Code, and no manual setup is required. Updates, scaling and availability are handled by the vendor, which leaves the developer free to build instead of managing server infrastructure.

The feature is not restricted to a fixed list of partners. According to the announcement, Claude Code can be integrated with any remote MCP server. Anthropic added that the ecosystem of servers is growing, so new capabilities are constantly coming online.